# The Update Service Account Workspace Member endpoint

The beta organization API of the Claude API includes an endpoint for changing the role that a service account holds in a workspace. Its name is Update Service Account Workspace Member, and it is called as follows:

```
POST /v1/organizations/workspaces/{workspace_id}/service_accounts/{service_account_id}
```

Two path parameters identify the membership to change. Both are strings: `workspace_id` is the ID of the workspace, and `service_account_id` is the ID of the service account. The workspace comes first in the path and the service account second.

The request body carries one parameter, `workspace_role`, whose type is `BetaNoBillingWorkspaceRole`. It states the new role for the service account in that workspace. The value is a replacement, so once the call succeeds the earlier role no longer applies. Four values are allowed:

| `workspace_role` value |
|---|
| `"workspace_admin"` |
| `"workspace_developer"` |
| `"workspace_restricted_developer"` |
| `"workspace_user"` |

A body that sets a service account to the developer role therefore reads:

```json
{"workspace_role": "workspace_developer"}
```

The endpoint also accepts two headers, and each of them is optional. The `anthropic-version` header is a string, and the `anthropic-beta` header is an array of `AnthropicBeta` values.

Callers authenticate with an OAuth access token that has the `org:admin` scope, because this endpoint does not accept Admin API keys. The update applies only to explicit memberships, and it does not work on archived workspaces or archived service accounts.